**Catching bad quotes without paying for a grader**

A document Q&A agent built on Claude Managed Agents (beta) may cite passages that the application wants verified. Ordinary code can test whether every quoted passage matches the document's text verbatim, with no model involved. If the test fails, the application may return the answer to the session that produced it, keeping retries to a few at most. For agents handling questions one by one, where model-based second passes are discouraged for cost, this is the acceptable form of verification: a code-only check.